**Q: A coworker told me Anthropic's C# SDK is GitHub-only and you can't get it as a NuGet package. Is that right?**

That information is out of date. Version 10.0.1 of the Anthropic C# SDK, released on 2025-11-18, enabled publishing to NuGet, the .NET package registry. The same release renamed the C# package to `Anthropic`, so that is the name to look for. Its README was also updated for NuGet instead of just GitHub, which may be where your coworker's impression came from. Instructions written before that date may predate both the rename to `Anthropic` and the switch to NuGet publishing.